**Design note: screening Claude.ai chats for the AI Fluency Index**

*Problem.* The AI Fluency Index, Anthropic's February 2026 study of collaboration skills among Claude.ai users, needed conversations with enough substance for fluency behaviors to show up. The sample drew on one week of chats, January 20–26, 2026.

*Decision.* A screener kept only substantive exchanges with multiple back-and-forths between the user and Claude. It removed four kinds of chat: greetings, single-word exchanges, test messages, and pure chitchat. The remaining conversations went to 11 binary classifiers, each checking for the presence or absence of one behavioral indicator. Since those classifiers ran separately, a retained conversation could be marked for more than one indicator.

*Risk.* Any filter might discard conversations that contained fluency behaviors, which could shift the ranking of which behaviors were most or least common.

*Check.* Anthropic manually reviewed 200 chats that the screener had excluded. The review indicated that chats of that kind did not qualify for any AI fluency indicator. On that basis Anthropic stated confidence that the screener did not affect the relative rankings of the behaviors it observed.

*Result across the week.* Within the filtered sample, indicator rates held steady from one day to the next, and most behaviors moved by only 1–5 percentage points between days.